**Q: Why bother with a releases web page? The registry has the Claude Enterprise MCP tunnel digests, and cosign tells me if they're legit.**

Cosign checks the signature and provenance of an artifact, but older signed releases also pass the signature check. A digest picked from the registry could therefore verify cleanly and still belong to an old release. Take the Helm chart version and the three digests (chart, `tunnel-gateway`, `tunnel-client`) from the MCP tunnel releases page, and use those values in the cosign commands and in the deployment steps that follow.

The page has a second use: if the signing identity changes, it gives the new value for cosign's `--certificate-identity-regexp` flag.